The `organization_compliance_restricted` 403 and the delete 403 with no error code are both inconclusive about whether a project exists. The Claude Compliance API can return either one, for a project in the new projects experience, after an earlier call has already deleted that project. Receiving one of them is therefore not proof that the project remains, and its state needs a separate check.